**Role, terms and access behind missing EFS controls**

Your role, your organization's acceptance of terms and your access are the things to verify when certain Enterprise Frontier Safeguards (EFS) controls don't appear in the Claude Console. Access to EFS is what to review when the **Programs** page shows no **Configure** control. The Organization Admin role and accepted EFS terms are the two checks for an absent **EFS eligible** control, and the Anthropic account team takes over if both already hold.